A screenshot of a page that failed to load lets the model see what went wrong. To attach one to an error in the Anthropic Python SDK, a `@beta_tool` function builds a text block and an image block and passes both in a list to `ToolError`.

```py
from anthropic import beta_tool
from anthropic.lib.tools import ToolError

@beta_tool
def take_screenshot(url: str) -> str:
    """Take a screenshot of a URL."""
    result = capture(url)
    if result.error:
        raise ToolError([
            {"type": "text", "text": f"Failed to load page: {result.error}"},
            {"type": "image", "source": {"type": "base64", "data": result.screenshot, "media_type": "image/png"}},
        ])
    return result.data
```

`capture` is the application's own function. This technique does not carry over to browser and computer toolsets, because only the text blocks of their errors go out.